A 200 (success) status from the Claude API says nothing about whether each page retrieval worked. When the web fetch tool hits an error, the failure is written into the response body, Claude receives it as the tool's result, and the turn goes on. To detect it, look through the response for `web_fetch_tool_result` blocks and read `content.error_code` wherever the `type` of `content` is `web_fetch_tool_result_error`.